The 64,000-token mark was crossed by very few agent turns in Anthropic's internal repository-task runs, where the output cap (the per-turn token limit) was 128,000. Claude Opus 5.5 had no such turn, and its longest was about 61,000 tokens. Claude Fable 5.1 had 2 among 14,331 turns, one of which reached 128,000. Claude Fable 5.2 had 7 among 17,750 turns, a count that includes the turns of attempts that were canceled and run again.